An engineering director at a game studio is deciding how much programming to hand over to automated systems, and he asks whether any company does this at scale and what keeps it safe. Anthropic offers a figure. As of July 2026, more than 50% of all code submitted for pull requests at Anthropic was authored by its internal version of a Claude Tag-like system. Claude Tag is Anthropic's shared workspace agent, which human teams tag into places like Slack.

Deputy CISO Jason Clinton reports the number in his CISO's guide to agentic AI and names the primary reasons Anthropic can run this safely. All of the work happens in ephemeral VMs, short-lived virtual machines separated from Anthropic's production keys and accounts, and a human reviews the code before anything lands.